`transcript_page_read_limit_exceeded`, a 400 error code from the Claude Compliance API's `GET /v1/compliance/apps/sessions/local/{session_id}/messages` endpoint, means that retrying will not help. If the failed request used `order=desc`, restart the walk (one pass through the session's pages) oldest first. Omit `page`, omit `order` or set `order=asc`, and follow `next_page` until it is `null`. Messages saved during the newest-first read keep the same `id`, so deduplicate on `id`.